Clustering of failures by material lot becomes meaningful once it is known that they did not also group by shift or by operator. A check that turned up nothing is therefore evidence, and its place is the appendix. Clean results are reported beside those that found something, while any check unable to run is listed apart, since merging these three states would mislead the reader. The reporting rule is set by the root-cause-capa skill in Anthropic's Claude for Manufacturing plugin.